**I assumed the claude-for-legal takedown skill would find the host's DMCA form and file the notice for me once it was drafted. Does it handle that last step?**

That assumption is mistaken. The `/ip-legal:takedown` skill in the ip-legal plugin of Anthropic's claude-for-legal repository is for drafting only, and it does not submit notices. You submit the notice yourself through the service provider's designated channel. The skill will note which intake path is expected, but choosing the provider's intake form is left to you, and nothing is auto-submitted on your behalf.